A new hire on an infrastructure team is drawing a map of where each agent's model requests are processed. For a few agents, no region was ever set, and he asks where their requests go.

The `anthropic_beta_agents` data source in the Anthropic Terraform provider reports an agent's setting as `items.model.inference_geo`, a read-only String giving the geographic region for model inference. When it is unset, requests fall through to the workspace's `default_inference_geo`. For those agents, the workspace default is the value that belongs on his map.

```hcl
data "anthropic_beta_agents" "all" {}

output "agent_regions" {
  value = {
    for a in data.anthropic_beta_agents.all.items :
    a.id => a.model.inference_geo
  }
}
```

The output pairs each Claude Managed Agents agent's `id` with its own `inference_geo` setting.